The create response for a Claude Managed Agents scheduled deployment (beta), a resource that starts agent sessions on a cron schedule, includes a deployment object. In the example below, the new deployment has a `depl_` ID, is `"active"`, has a null `paused_reason`, and repeats the submitted `type`, `expression` and `timezone` next to a null `last_run_at`:

```json
{
  "id": "depl_01xyz",
  "status": "active",
  "paused_reason": null,
  "schedule": {
    "type": "cron",
    "expression": "0 20 * * 5",
    "timezone": "America/New_York",
    "last_run_at": null,
    "upcoming_runs_at": [
      "2026-05-09T00:00:00Z",
      "2026-05-16T00:00:00Z",
      "2026-05-23T00:00:00Z"
    ]
  }
}
```